Owen, a sales operations lead, wants the whole sales floor to view his pipeline dashboard using his Salesforce connection, since several new hires don't have one. He can't find the switch.

What he needs is live sharing, a beta feature of Claude Data that lets people in his organization see a dashboard's results from his connections. It is on by default on Team plans and off by default on Enterprise plans. To turn it on for this dashboard:

1. Review what the dashboard shows. Live sharing runs on his access, so viewers see the results even with no access of their own.
2. Open the **Sources** menu on the artifact, meaning the saved dashboard.
3. Select "Your access" next to each MCP connector, the connection that links Claude to a data source.

He then clicks "Share" to give colleagues the dashboard.